**I registered `https://example.com/hooks` for Managed Agents webhooks, and my framework bounces it to `/hooks/` with a trailing slash. One delivery later the endpoint was off. Shouldn't Anthropic just follow the hop?**

Redirects are never followed. Any `3xx` response disables the endpoint immediately, on the first attempt, and that delivery isn't retried. The endpoint's `disabled_reason` then reads:

```
auto-disabled: endpoint URL returned a redirect (3xx)
```

Make the registered URL answer the POST directly, either by registering the final address or by removing the redirect for that route. The disable is reversible from the Console. Events emitted while the endpoint was off are not replayed, so fetch or list your resources to see what changed in the meantime.